**The MCP servers are already configured on my agent, so a locked-down environment lets them through automatically, right?**

It doesn't by default. In a Claude API `cloud` environment with `limited` networking, created through the beta call `POST /v1/environments`, the field `allow_mcp_servers` defaults to `false`. Setting it to `true` permits outbound access to the MCP server endpoints configured on the agent, beyond the domains that you list in `allowed_hosts` (the array of domains the container can reach). With the flag on, those endpoints don't have to appear in that array.

```json
{
  "type": "cloud",
  "networking": {
    "type": "limited",
    "allow_mcp_servers": true,
    "allowed_hosts": ["api.example.com"]
  }
}
```